**For our incident runbook: the step for an exposed `sk-ant-oat01-...` key on self-hosted Claude Managed Agents currently says "ask Anthropic to revoke." Good enough?**

Rewrite that step. The value is `ANTHROPIC_ENVIRONMENT_KEY`, the credential for one self-hosted environment's work queue, and Anthropic cannot fast-revoke it after a leak. Custody and rotation belong to you as the operator. The runbook should tell the on-call engineer to rotate the key on any exposure; environment keys are generated in the Console with "Generate environment key" on the environment page. It should also say where the key normally lives, which is a secrets manager. A plan that waits on a quick revocation from Anthropic depends on something Anthropic cannot do.